**Call follow-up with /donor-and-funder-relations**

`/donor-and-funder-relations`, one of the Claude for Nonprofits fundraising skills in Claude Cowork, handles the follow-up after a call with a funder. Once the call is over, share your notes with Claude. Claude writes them up and drafts the thank-you note. The same skill can prepare a brief before the call, so it covers both the preparation and the follow-up.